The `study-plan` skill of the Law Student plugin in Anthropic's claude-for-legal repository calls its output "a living plan, not a calendar export". The plan sets out weeks to the exam, sessions per day, subjects per week and session types, and then adapts as the student actually does the sessions. It has a second role as well: the downstream bar-prep, flashcards, drill and irac skills get a shared schedule to honor, so the student isn't asked what to study every time they open a session.